Flash sales on a sneaker marketplace make its listing-description service fail with 429 errors from the Claude Messages API. The developer's retry loop discards the response and tries again immediately.

The response carries what she needs. Messages API rate limits are measured per model class in requests per minute (RPM), input tokens per minute (ITPM) and output tokens per minute (OTPM). Exceeding any one of them produces a 429 error that describes which limit was exceeded, so logging the error shows where the pressure lies. When the response includes a `retry-after` header, the loop should wait that many seconds before sending again.

A flash sale can also cause 429 errors for another reason: a sharp increase in usage can hit a ramp limit, which caps how fast an organization's token usage on a model can grow.